# Review notes: an auto-continue client for self-hosted Claude Managed Agents

The proposal under review is a client that answers every `tool_use_limit_reached_error` with a `user.message`, for an agent whose `bash` calls fall under the `always_ask` permission policy.

**Add a session budget before merging.** A `user.message` is the correct way to resume after this error. Automating it without a session budget, though, leaves the session free to spend an unlimited amount.

**Drop the task to raise the tool-call limit.** The limit isn't adjustable. It trips when the primary thread reaches 500 replies in a row that call tools while no worker (the process that runs tools like `bash`) or client has answered between them. An agent that uses only MCP tools is an example of how that happens.

**Inspect the error's message.** The same error has a second cause, recognizable by a message that starts with:

```text
This turn stopped because 5 model responses
```

In this case the replies ran out of room in the middle of a tool call. The follow-up should ask for the work in smaller pieces.

**Expect `bash` denials that show no prompt.** With `always_ask`, the server denies a command containing certain invisible or control characters, since those can conceal text. Windows line endings are a likely trigger, and so are non-breaking spaces that came in through pasting. The agent should be told to write any such character as an escape sequence.